`ngrok`, placed in front of a local callback server, is described in the Zoom plugin's OAuth guide as the best match for the real OAuth flow during development. Your own app receives the callback directly and can exchange the authorization code for tokens automatically.

```text
Local app: http://localhost:3000/oauth/zoom/callback
Public redirect URL: https://your-subdomain.ngrok.app/oauth/zoom/callback
```

The setup requires running both a local server and the tunnel. It also exposes a local service to the internet, so the guide says to keep the callback narrow and temporary.